`anthropic-efs-<RoleDigest>-<ending>` is the naming pattern for the IAM roles through which Anthropic reaches your Amazon S3 bucket in customer-owned storage. That feature of Enterprise Frontier Safeguards (EFS, in beta) keeps a workspace's Sealed Safety Data in a bucket in your own cloud account. The `RoleDigest` part is a 20-character value specific to your setup. There are seven endings, one for each role: `ingest`, `read`, `maintenance`, `media-erasure`, `verify`, `transcripts`, and `review`. Each role permits a single kind of work.